`off_format` is the mark the Claude for Manufacturing supplier-quote-request skill gives a bid when any mandated field is missing or in another shape. Every field not supplied is listed by name in `fields_missing`. Claude is told to build that list by checking each mandated field in turn, not by noticing what stands out. The fields are unit price at each quantity break, currency, lead time for first article and production from a named event, tooling price or a statement that none is needed, tooling ownership, MOQ (minimum order quantity), validity, and quality clause acceptance.